Create Tunnel Certificate and List Tunnel Certificates are endpoints of the Claude platform's Tunnels API that share one path nested under a tunnel, where `{tunnel_id}` identifies that tunnel. POST creates a certificate, and GET lists the tunnel's certificates.

```
POST /v1/tunnels/{tunnel_id}/certificates
GET  /v1/tunnels/{tunnel_id}/certificates
```

The Tunnels API is in research preview, requires the `anthropic-beta: mcp-tunnels-2026-06-22` header, and may change without a deprecation period.